**Questions and answers on D&B Risk Analytics**

*Who publishes it, and where is it found?*
The plugin comes from Dun & Bradstreet. It is listed in the Claude marketplace at claude.com/marketplace/plugins/dnb-risk-analytics and can be added to Claude from there, under the tagline "Execute risk workflows powered by the D&B Commercial Graph™".

*What does Dun & Bradstreet say its data is anchored in?*
The company says its verified risk data is anchored in the D‑U‑N‑S® Number, a business identifier that it describes as the global standard.

*What is that foundation said to be for?*
By Dun & Bradstreet's account, the verified data and policy-driven logic together underpin consistent decisioning across systems of record, as well as scalable risk operations in regulated environments.

*How many tools have "Screening" in their names?*
Four of them do: RAScreeningEventsTool, RAScreeningMatchesTool, RAScreeningSubjectsTool and RAScreeningAlertsTool.

*Which tools mention alerts or notifications?*
Besides RAScreeningAlertsTool, the plugin lists RADnBAlertsTool and RANotificationsTool. Two tool names therefore contain "Alerts", and one contains "Notifications".

*Are there tools named for filings, government data or events?*
Yes. RAPublicFilingsTool, RAGovernmentIndicatorsTool and RASpecialEventsTool are all in the plugin's list. RASpecialEventsTool is a separate entry from RAScreeningEventsTool, although both names include the word "Events".